**Q: I want to try Opus 5.5 for one afternoon's refactor in my terminal without making it my permanent choice. Can Claude Code do that?**

Yes, the `--model` flag is meant for one-time changes. Open a fresh terminal session and launch Claude Code with the flag followed by the model's ID. For Opus 5.5 the command is:

```
claude --model claude-opus-5-5
```

The choice holds for that session only. Any supported model works the same way as long as you type its exact ID. Haiku 4.5, for example, has a date in its ID:

```
claude --model claude-haiku-4-5-20251001
```

The flag applies to terminal sessions. In Claude Desktop you would use the `/model` command instead.